**Mapping a feature's data handling status to an API path**

An inventory of Claude API paths and their data handling status needs one row for MCP tunnels on Claude Platform, the research preview that carries encrypted traffic to private Model Context Protocol servers. In that row, the HIPAA column reads not eligible, and so does the column for zero data retention. The path that the row describes is `/v1/tunnels`.